Most questions about who can use a web connector in Claude have a simple answer: all users on Claude, Cowork, Claude Desktop and Claude Mobile (iOS and Android). One connector carries a separate note, because it is part of Personal Finance in Claude and comes with requirements and limits of its own. That connector is Plaid, and the Personal Finance conditions are the ones to look up before using it.